Two product managers at a newsroom tools company read the same sample summary of a court ruling. One calls it excellent, and the other says it missed the point. The developer, who is about to build the feature on Claude, had hoped for a single score that would settle the matter.

Judging the quality of a summary is a notoriously hard task. Unlike many other natural language processing tasks, it often has no clear-cut, objective metrics. The process can be highly subjective, because different readers value different aspects of a summary. For this reason, establishing success criteria is a step to take before building legal summarization with Claude. Success criteria are the qualities used to assess how well Claude performs, such as factual correctness, conciseness or readability. The developer gets both managers to agree on them first.